**Crawl-delay**

Crawl-delay is a non-standard extension to robots.txt that Anthropic supports so that site owners can limit crawling activity. It limits a bot's crawling rather than blocking the bot from the site. A rule names the bot on a `User-agent` line and follows it with a `Crawl-delay` line. This example applies to ClaudeBot, the Anthropic robot that collects web content that could contribute to model training:

```
User-agent: ClaudeBot
Crawl-delay: 1
```